**Email settings are edited on our Docker Compose install of self-hosted Claude Managed Agents. We started the stack with a couple of `-f` files. How do I apply the change and check that it came up?**

Recreate the server container, using the same `-f` options (or the same `COMPOSE_FILE` value) that started the stack. Work in a terminal with no `ANTHROPIC_`, `CMA_`, `SSL_CERT_`, or proxy variables set.

```bash
docker compose up -d --force-recreate cma-server
docker compose ps cma-server
```

The second command should show `healthy`. When it doesn't, read the logs:

```bash
docker compose logs migrate cma-server
```

The restart fails any check that is running at that moment. For proof that the email settings are in use, find `risk detection digest email: on` in the startup log.